**Worked Example: A Hostile String Passing Through `diligence-grid`**

Suppose a deal team runs grid mode of the `diligence-grid` managed-agent template from Anthropic's anthropics/claude-for-legal repository. Grid mode is the `tabular-review` skill run headless over a fleet of extractor workers. It takes a folder of documents and a column schema and builds a table with a row for each document, a column for each data point, and a verbatim quote behind every cell. One contract in the folder was uploaded by the counterparty and contains a string of the form `=HYPERLINK(...)`.

**Reading.** Only `doc-reader` and `extractor` touch the contract, both read-only and both limited to `Read` and `Grep`. `doc-reader` has read connectors to Box, Google Drive and iManage, while `extractor` has no connectors. They return length-capped, schema-validated JSON. Assume one verbatim quote in that JSON starts with the hostile string.

**Normalizing.** The `normalizer` and orchestrator (`Read`, `Grep`, `Glob`, `Agent`) see only the structured data. Their only possible connector is optional, read-only Definely.

**Writing.** `grid-writer` has `Read` and `Write`, has no connectors, and does not touch untrusted documents. It checks the first character of every cell against `=`, `+`, `-`, `@`, tab and carriage return. The check covers values, verbatim quotes, locations, document names and column labels. This quote begins with `=`, so it gains a single apostrophe before it lands in the CSV:

```
before: =HYPERLINK(...)
after:  '=HYPERLINK(...)
```

**Why the step is mandatory.** The README says that counterparty-uploaded contracts routinely contain strings that Excel and Google Sheets would otherwise execute as formulas the moment the deal team opens the file. Its examples are `=HYPERLINK(...)` exfiltration and `=cmd|...` DDE on older Excel. Of the two CSVs the agent writes, the sources CSV is the larger exposure, since verbatim quotes are the surface an attacker controls.